**When a requested path leaves `/memories`**

A file request that points anywhere other than `/memories` must be refused, and the refusal is your code's job. Claude only asks for operations such as viewing or creating a file, and your application executes them against storage that you control. The component responsible is the client-side handler for the Claude API memory tool. Listing `{"type": "memory_20250818", "name": "memory"}` in `tools` is step one. Step two is that handler, with an implementation for each command and the path traversal check in place.